**How always-on thinking reshapes a Claude Sonnet 5.6 integration**

Thinking can't be disabled on Claude Sonnet 5.6, and several migration steps for Messages API code concern it.

The first concerns requests that never used thinking. Whatever model the code called before, those requests move to adaptive thinking at `low` effort, and their output limit (`max_tokens`) goes up. Effort is set with `output_config.effort`, whose default on Claude Sonnet 5.6 is `medium`. Code written for Claude Sonnet 4.6, Sonnet 4.5, Sonnet 4, or Haiku 4.5 has one more job: thinking budgets give way to an effort level.

The second concerns reading responses. Every migrating application must handle thinking blocks, the parts of a response that carry the model's thinking. An application that shows thinking text to users, or shows the text that appears between tool calls, also sets the thinking display.

The third concerns what goes back to the API. An application that returns thinking blocks in later requests keeps three things unchanged: the earlier turns, the system prompt, and the tools. Teams arriving from Claude Sonnet 5.5 or Claude Haiku 5.5 should roll out any migration step that alters the system prompt or tools in new conversations.

The last concerns waiting. Three kinds of setup need to show progress and avoid timeouts with Claude Sonnet 5.6, regardless of the starting model:

- applications that stream thinking summaries
- applications that use LiteLLM
- clients that wait for text